Ben teaches a coding bootcamp and starts every Claude Code demo by typing a request to answer in a teaching manner, with explanations laid out the same way each time. He wants that as a setting he can switch.

An output style does this. Output styles are `output-styles/*.md` files: custom instruction sets that adjust how Claude works, and the place to change how Claude formats responses. They exist at project or global scope. Ben can commit one under `.claude/output-styles/` for the course repository or keep it in `~/.claude/output-styles/` for every project on his machine.

He selects it with `/output-style` or `/config` in a session, or with the `outputStyle` key in settings. In the terminal, styles are read at startup, so he restarts Claude Code after adding or editing one.